**We rotate our Claude API keys already. Honestly, isn't that all the upkeep an organization needs?**

Periodic rotation is one item on a longer list. For keys, also monitor usage and audit each key's `expires_at`, the field that says when the key expires (`null` means it has no expiration). The Admin API's Python SDK call for a Claude Console organization makes that audit short:

```python
client = anthropic.Anthropic()

for api_key in client.organization.api_keys.list(limit=10, status="active"):
    print(f"{api_key.name}: {api_key.expires_at}")
```

Beyond keys, review member roles and permissions regularly, archive workspaces that nobody uses anymore, and delete pending invites you no longer need. Give workspaces and API keys meaningful names and descriptions as well.